Browser sessions that land in a user's history, follow the user from one surface to another, and work with the user's skills, plugins and connectors are what the Claude in Chrome extension offers when its side panel runs as a Claude Cowork session. Pro, Max, Ultra and Team plans run the panel this way, while Enterprise organizations get this Cowork side panel after enabling it.